# Worked example: upgrading a Claude Sonnet 4 file-editing agent on Google Cloud

A team runs an agent on Claude Sonnet 4 through a regional endpoint of Claude Models on Google Cloud (Google managed). The agent edits files with the text editor tool. The team wants Claude Sonnet 5.6, and this example follows the endpoint, tool and stop reason parts of that migration.

**The endpoint comes first.** Regional endpoints on this platform don't serve Claude Sonnet 5.6. The team points its client at a global endpoint. A multi-region endpoint would also have worked.

**Next is the text editor tool.** The only version that Claude Sonnet 5.6 accepts is `text_editor_20250728`. The team adopts that version and sets the tool's name to `str_replace_based_edit_tool`. Its command handler has a branch for `undo_edit`, which gets deleted. This agent has no code execution tool, but an agent that did would move to `code_execution_20260521` at the same time.

**Stop reasons need a new case.** A stop reason is the value that says why a response ended. If a response fills the context window, Claude Sonnet 5.6 ends it with `model_context_window_exceeded`. The team adds that value to its stop reason handling so that a response cut off this way is recognized.

**The tool plan can grow.** The team intends to add about 40 tools of its own marked `strict: true`. Claude 5.5 and earlier models capped a request at 20 strict tools, while Claude Sonnet 5.6 permits 256 and lifts the limits on optional and union-type parameters. All 40 fit in one request, provided that each schema respects the other JSON Schema limitations, which still hold.